Developer API key creation in the Claude Console is a set of steps meant for the Claude API: sign in, open `platform.claude.com/keys/api-keys`, click **Create key**, and store the resulting secret. Those steps are not the ones to follow if you use Claude through a cloud platform. In that case, authenticate by following the steps that the cloud platform itself provides.